The device-code flow is the default Entra ID sign-in flow for Claude Desktop on 3P (third-party) with Microsoft Foundry. In it, the app displays a short verification code that the user enters on the Microsoft sign-in page. The flow has one requirement under **Authentication** on the Entra ID app registration: **Allow public client flows** must be enabled. Without that setting, Entra ID rejects device-code sign-in.